An organisation set up under a Business Associate Agreement (BAA) cannot receive a program grant during the beta, when no BAA covers the program, and workloads involving protected health information (PHI) fall out of scope for the same reason. Besides PHI, users are told to withhold patient-derived sequences or data, any sequence or structure they lack the right to process, and anything beyond their declared use case. These limits appear in the Binder Gauntlet guide in Anthropic's `anthropics/life-sciences` repository.